**Three written outputs of Anthropic's CI on-call system, compared**

Anthropic's Continuous Integration (CI) team runs Claude Tag as its Slack-based first responder for CI/CD failures. According to engineer Sachin Malhotra's article of August 18, 2026, the system writes for three different audiences.

| Output | Reader | Purpose |
|---|---|---|
| lessons.md | Claude | A journal that Claude keeps for itself |
| Handoff reports, every Monday | Humans on the team | Daily and weekly summaries let one member pick up where another left off |
| ci-weather report | Anyone in the company | The full picture across multiple incidents |

The broadest of the three comes from an agent that the team created and named ci-weather. It draws on four inputs: each incident's Slack channel, build metrics, merge queue stats and deploy lag. From these it posts a newsroom-style report to a single public channel. Engineers who are deciding whether to hold their merges, or who want to know what's wrong with CI, can read that channel instead of pinging the CI team.

Getting this report right took repeated work, and the team had to revise its format several times. In Malhotra's account, Claude can one-shot a skill that generates a status report, meaning it can write the skill in a single attempt, but what makes the report readable is team-specific taste. As he put it, "It's human communication, not plumbing."

Malhotra counted incident communications among the tasks that Claude had taken off his hands, along with the tedious parts of his job and the after-hours disruptions. He said this let him concentrate on medium- and long-term architectural changes for system reliability, and he argued that "the only way to keep up with agentic coding is agentic CI."